A developer who finds no thinking between tool calls on Claude Opus 4.5 or Claude Haiku 4.5 should check two requirements. The request must use the deprecated extended thinking feature, and it must opt in to a beta. For `claude-opus-4-5-20251101` and `claude-haiku-4-5-20251001`, that combination is the only way to get interleaved thinking. The header that enables the beta is `interleaved-thinking-2025-05-14`.